Deep into a long conversation, a bioinformatician finds the flicker in her Claude Code display distracting. She does not want to start over, and she also wants the view to stay put when she scrolls up to read earlier output.

Claude Code 2.1.110 added the `/tui` command along with a `tui` setting. This command switches to flicker-free rendering in the same conversation, so she keeps her place:

```
/tui fullscreen
```

The scrolling question has its own answer from that release. The `autoScrollEnabled` config was added to disable conversation auto-scroll in fullscreen mode. It concerns fullscreen mode specifically, so it pairs with the switch she has just made.